**Spend cap**

A spend cap in Claude for Government limits how much one organization can spend from its billing account within a time window. The billing account is the pool of dollar credit that Anthropic sets up for the tenant. Two windows exist: a 5-hour window and a 7-day window. Caps are per organization, and tenant administrators set them on the Billing page.